**Too many nested results from a memory listing**

Listing the root of a Claude Managed Agents memory store (beta, text documents organized by path) returns every nested memory, because the default covers the whole subtree under `path_prefix`; an explicit `0` does the same. To see just the top level, restrict the call to immediate children. There is no middle setting: a value like `2` is answered with a `400` error. The parameter is `depth`, shown here in Python:

```python
page = client.beta.memory_stores.memories.list(
    store.id,
    path_prefix="/",
    depth=1,
)
```